**Batch processing on the Claude API: half off my whole bill?**

Not the whole bill. The ceiling is 50% of the spend on standard-tier traffic that no one is waiting on. Two groups fall out of the calculation: requests that already run as batch, and requests where someone needs the answer right away, because batching adds latency.

As an illustration, if $1,000 of a $4,000 monthly bill is standard-tier work that can wait, the most batching can save is $500, not $2,000. Confirm the current batch discount on Anthropic's Pricing page before computing your figure, and check that batch processing is available on the platform you deploy to.